HIPAA-ready Enterprise plans affect comments on Security posture attestations in claude.ai, the records of how an organization stands on security controls. Anthropic stores an attestation's fields on such a plan. The comment, a written answer saved with the attestation, usually cannot be saved, although any comment that was saved is stored. A data-handling setting that blocks comments holds even when the organization also uses customer-managed encryption keys (CMEK) or zero data retention (ZDR) for Claude Code.